**Who to ask when risk detection has paused your agent**

A developer on a self-hosted Claude Managed Agents server who finds an agent paused by risk detection can't resume it without being an administrator. The same limit holds if an administrator was the one who paused it. In both situations, the way forward is to ask an administrator, the only role able to resume the agent. Should the agent's page show no **Resume**, risk detection might be off on that server.